**Finding the gateway address for Claude Code on Claude for Government**

Claude Code's **Cloud gateway** sign-in screen needs an address to connect to. Agencies with their own hostname for Claude for Government get the right one from their Anthropic representative. All others take the domain they use for Claude for Government, the same host found in Claude Desktop's `bootstrapUrl`, and build `https://<claude-for-government-host>/gateway-api`. No credentials are part of it. For this early access setup, the result goes into a mandatory managed settings key, `forceLoginGatewayUrl`:

```json
"forceLoginGatewayUrl": "https://<claude-for-government-host>/gateway-api"
```